"Configure webhook," found in the menu of a GitLab-synced organization plugin marketplace (beta, on Claude Team and Enterprise plans), is where an admin gets a replacement for a lost webhook token. Inside it, click "Remove webhook" and then "Enable webhook," and Claude issues a new token. The previous token stops working after this.